A writing platform charges authors credits for each draft and reconciles those credits against its Claude API spend. Some requests are declined before a single word comes back. The developer's cost tracker still books those calls as paid, and its totals run higher than the actual bill.

The tracker is following an outdated rule. Since June 2, 2026, the Claude API does not bill a request that returns `stop_reason: "refusal"` without Claude having generated any output. A refusal is a response in which the request was declined. The same holds for Claude Fable 5 (`claude-fable-5`), whose safety classifiers can decline requests: a request refused before any output is generated is not billed.

The fix tests two conditions together: `stop_reason` equals `"refusal"`, and no output was generated. Calls that meet both are recorded at zero cost. The rule covers only refusals with no generated output.